**`next_page` and `page` in Claude Files API listings**

`next_page` is a cursor in the response of the Claude Files API list endpoint, the paginated endpoint that returns uploaded files. Passing its value back as the `page` parameter of another list request fetches the following page. With the SDK, a list call such as Python's `client.files.list()` returns the first page, and auto-pagination helpers are provided for the rest.